# What the Claude Code extension for VS Code does

The Claude Code extension adds a chat panel to VS Code, where you talk with Claude next to the files you are working on. The panel runs on a copy of Claude Code bundled inside the extension. For that reason, the path from installation to a first message has a single remaining step, which is signing in.

A question typed in the panel doesn't arrive alone. By default, Claude sees the file you have open and whatever text you have selected in it. When that isn't enough, it can search the project and read other files. A developer can select a function, ask what calls it, and let Claude look for the answer without pasting any code.

The extension's main features fall into five groups:

- **Chat.** You point Claude at files, switch models, and work with its responses.
- **Control over edits.** You can approve each edit, review a plan before work starts, or undo changes.
- **Sessions and background tasks.** Conversations can run side by side, and past ones can be resumed.
- **Other tools.** MCP servers and plugins can be added, and Claude can be allowed to use Chrome.
- **Accounts and usage.** You can switch accounts, use a provider, and see your usage.

For people who prefer to learn inside the editor, the extension has a guided tour. It starts from VS Code's Command Palette, which opens with `Cmd+Shift+P` on Mac and `Ctrl+Shift+P` on Windows or Linux. The command to run is **Claude Code: Open Walkthrough**.